Clear discovery, one benefit Anthropic lists for pairing skills with Model Context Protocol (MCP) connections, means that a skill tells Claude where to look. Anthropic's December 19, 2025 article on skills and MCP servers offers two illustrations. A meeting prep skill might specify checking the project page first, then previous meeting notes, then stakeholder profiles. A research skill might say to start with the shared drive, cross-reference against the CRM, and then fill gaps with web search.